A freelancer building a booking calendar for a client is about to type the client's own website address into the field for her interface's origin. Claude uses a different format, derived from the server's address.

The calendar is an MCP App, interactive UI that an MCP server renders inside a Claude conversation, and its `_meta.ui.domain` field names the sandbox origin it is served from. For Claude, the value is the first 32 hex characters of the SHA-256 of the MCP server URL, followed by `.claudemcpcontent.com`. The server URL `https://example.com/mcp` gives this value:

```text
c3d80a4ed901ee05b21755a88273b4a4.claudemcpcontent.com
```

She hashes her own server URL in the same way. The format is specific to Claude, since each host that supports MCP Apps defines its own.